**Q: I've used DestVI through `scvi.model`, so resolVI should be in `scvi.model` as well, shouldn't it? And what does it actually do?**

It is in a different module. The scvi-tools skill in Anthropic's bio-research plugin notes that resolVI is in `scvi.external`, not `scvi.model`, and the class is `scvi.external.RESOLVI`:

```python
model = scvi.external.RESOLVI(adata, semisupervised=True)
```

resolVI is a semi-supervised scvi-tools method that learns cell type assignments and spatially-aware representations directly from spatial data. It can optionally use initial cell type predictions, for example ones obtained from a reference. DestVI serves a different purpose: it performs deconvolution, estimating cell type proportions at each spot with a single-cell reference.